`rate_limit_error` is the error type the Claude API returns, with HTTP 429, while usage is paused because an organization reached its usage tier's monthly spend cap. An ordinary rate limit uses the same type. The spend-cap response, however, comes without a `retry-after` header. Retries fail until access resumes, and that includes the automatic retries performed by the SDK.

```json
{
  "type": "error",
  "error": {
    "type": "rate_limit_error",
    "message": "You have reached your API usage limits: your organization has crossed its monthly API usage threshold, set based on your organization's API tier. You will regain access on 2026-09-01 at 00:00 UTC.",
    "details": { "error_code": "enforced_spend_limit_reached" }
  },
  "request_id": "req_018EeWyXxfu5pfWkrYcMdjWG"
}
```